Where does the code go when Claude runs a shell command or a Python snippet through the Claude API? It executes inside a sandboxed container. That holds for Bash and for Python alike, with neither language running outside the sandbox. The Claude Platform feature that supplies this container and runs Claude's code in it is called the code execution tool.